`claude.ai Claude Docs` is a connector that Anthropic supplies itself. Connectors are MCP (Model Context Protocol) servers that reach Claude Code through a claude.ai login, and for this one neither you nor an organization Owner has to add anything. On accounts where Claude Docs is available, it appears in the `/mcp` list with no setup. Claude reaches for it when you ask for a document meant for other people. You can turn off this one connector without disabling the others.